Text color can show where each number in a financial model comes from. A value linked from another file appears in red (RGB 255,0,0), one pulled from a different worksheet of the same workbook in green (0,128,0), any formula or calculation in black (0,0,0), and a hardcoded input or scenario number in blue (0,0,255). Claude is given this scheme, which yields to the user's instructions or an existing template, by the `xlsx` skill in Anthropic's claude-agent-sdk-demos Excel demo.